Sensors in a beekeeping cooperative's hives trigger thousands of very short questions to Claude Opus 4.7, each with a function for reading hive temperature. The developer is weighing a move to Claude Opus 4.8 and wants the fixed per-request overhead for each.

When a Claude API request uses `tools`, the API automatically includes a special system prompt that enables tool use. On Claude Opus 4.7 it adds 675 tokens with `tool_choice` set to `auto` or `none`, and 804 tokens with `any` or `tool`. These are the largest counts among the models in the tool use pricing table.

On Claude Opus 4.8 the prompt adds 290 tokens for `auto` or `none` and 410 for `any` or `tool`, which is 385 and 394 fewer. The counts assume at least one tool and cover this prompt only, excluding tool definitions, `tool_use` blocks, and `tool_result` blocks.